**`desktop.close()` belongs in a `finally` block**

`desktop.close()` shuts down an instance of your desktop driver, a subclass of the beta class `BetaAbstractComputerToolset20260801` in Anthropic's TypeScript SDK. Put the call in `finally`, around the loop that consumes the tool runner. It then runs after a normal finish and also when an error interrupts the agent partway through its task.

```typescript
try {
  const runner = client.beta.messages.toolRunner({
    model: "claude-opus-5-6",
    max_tokens: 1024,
    tools: [desktop],
    messages: [{ role: "user", content: "Open the calculator and compute 17 * 23." }]
  });
  for await (const message of runner) {
    console.log(message);
  }
} finally {
  await desktop.close();
}
```